`msg_type: 12` is the Keep Alive Request in Zoom RTMS, and `msg_type: 13` is the response to it. Both RTMS WebSockets, signaling and media, require heartbeat responses. On receiving a 12, the client must immediately send a 13 that carries the timestamp from the received message. The Zoom plugin's RTMS guide in anthropics/knowledge-work-plugins marks this as critical and warns: "Failure to respond = connection closed!"

```javascript
ws.send(JSON.stringify({
  msg_type: 13,
  timestamp: receivedMessage.timestamp
}));
```